A mid-conversation `role: "system"` message, appended to `messages[]` in the Claude API, preserves the prompt cache in a way that editing the top-level `system` parameter does not. The message sits after the conversation history, so the cached prefix stays intact. Top-level `system` renders ahead of the entire history, and changing it causes every cached turn to be re-processed uncached. The message form works on supporting models and platforms; Claude Sonnet 5 does not support it.